A small candle shop runs on Hostinger: the storefront, the domain, the staff mailboxes, a newsletter list and a WordPress blog all live there. The owner's nephew, who looks after the technical side, wants to know whether one Claude plugin can reach all of these or only the website.

The Hostinger Connector plugin in the Claude marketplace lets a user deploy, manage and monitor eight groups of Hostinger services from Claude Code: Websites, Domains & DNS, Ecommerce, Email, Email Marketing, WordPress, Subscriptions & Payments, and VPS (virtual private servers). For the candle shop, the storefront falls under Ecommerce, the mailboxes under Email, the newsletter contacts under Email Marketing, the blog under WordPress, and the domain under Domains & DNS. Everything on his list is therefore within the plugin's coverage.